Moving a project's code to a newer Claude model is a job that Claude Code can carry out for you. You describe the target in ordinary words, such as the latest Claude Opus model, and put a slash command in front. The full instruction to enter in Claude Code uses `/claude-api`:

```text
/claude-api migrate this project to the latest Claude Opus model
```